**Q: New to this. I want to call Claude through Google Cloud from Python. Do I need to install anything beyond the normal `anthropic` package?**

You need one extra. The client you'll use is `AnthropicGoogleCloud`, part of the Anthropic Python SDK, and it connects to Claude Models on Google Cloud (Anthropic managed). It signs in with Google credentials, and the Google auth support for that is an optional dependency of the SDK. Ask for it by naming the `google_cloud` extra when you install:

```bash
pip install "anthropic[google_cloud]"
```

Type the extra with an underscore, as `google_cloud`, inside the square brackets. After the install, you import the client from the main package with `from anthropic import AnthropicGoogleCloud`, or import `AsyncAnthropicGoogleCloud` if your code is asynchronous.